Marisol, a nurse on rotating shifts, has a long weekend coming up and a friend's birthday meal to organize. She already has accounts with several booking and delivery apps, and she would like help pulling the plans together without switching to new services.

Anthropic suggests this very use in its Claude changelog entry on everyday app connectors: "Ask Claude to help plan a trip or a dinner with the apps you already use." Connectors link an outside service to Claude, and they now reach fifteen apps used outside work, among them Booking.com, Tripadvisor, Viator, Resy, Instacart, Uber and Uber Eats.

The approach for Marisol has two steps. She connects the services she already uses from that list, and then she asks Claude to help plan the weekend trip or the birthday dinner with those apps.